**Q: I'm pretty particular about my keyboard setup, and I'd love to remap things in Claude Code to suit my muscle memory. Can I do that, and where would I even begin?**

Start by running this command inside Claude Code:

```
/keybindings
```

Customizable keyboard shortcuts were added in Claude Code 2.1.18. The feature lets you configure keybindings per context, and it lets you create chord sequences as well. The 2.1.18 release note names `/keybindings` as the way to get started and points to https://code.claude.com/docs/en/keybindings for anyone who wants to learn more about personalizing their shortcuts.